An attendee of Anthropic's "Agents that remember — Memory stores and Dreaming" workshop (Code with Claude 2026, in anthropics/cwc-workshops) prefers clicking to typing long commands, and she wants her agent's old conversations boiled down into something it can recall. That job is a dream: an asynchronous batch run in Claude Managed Agents that reads past session transcripts and writes a new memory store.

In the Console she opens `https://platform.claude.com/workspaces/<workspace>/dreams` and presses **Dream**. The form takes session IDs as a comma-separated list, which her shell can print:

```bash
echo "$HIST1,$HIST2,$HIST3,$SES_C,$SES_D"
```

`HIST1` to `HIST3` are the three historical sessions seeded by the workshop's bootstrap script, and `SES_C` and `SES_D` are sessions she created with the CLI. Someone who made the other sessions in the Console can print only `"$HIST1,$HIST2,$HIST3"`. The same Dreams page then shows the run's live progress.